Build retries into any application that calls Claude in Microsoft Foundry, since going over the rate limit causes requests to fail. Instead of resending at once, pause, try again, and make each pause longer than the last, for example by doubling it. That pattern is called exponential backoff, and the response that should trigger it is `429 Too Many Requests`.